Endpoints and parameters that work in a Claude login integration today may be different later, and a team planning a launch around that integration should weigh Anthropic's caution that it might not suit production. Both points follow from the feature's status. Sign in with Claude on Claude Platform is prerelease software, governed by the Service Specific Terms together with whatever agreement the developer has with Anthropic, such as the Commercial Terms of Service. Anthropic calls software offered this way a Beta Service.